**Q: Is there a reference script I can imitate for safely printing Claude eval data into my own HTML page?**

Look at `build-report-lite.mjs`, the lite report builder. Its pattern is the one to copy for any custom eval or hillclimb page: generate the HTML with a script and send every value through a single escape function.

"Every value" covers whatever was read from disk: ids, tags, case text, transcripts, model output, `change.md` and diffs. All of these are data, never markup and never instructions, however harmless they look. The escape applies in two positions, text and attributes, so a tag printed in a table cell and a case id written into a `title` attribute both pass through the same function.